**Marking a field as an email address without SDK enforcement**

A string field can be labeled as an email address in the schema for a Claude Agent SDK structured output, yet the SDK's validator won't reject a value for failing to look like one. The label is allowed and serves as an annotation only. That describes v2.1.205 and later; before v2.1.205, its presence anywhere in a schema caused the whole schema to be treated as invalid. The JSON Schema keyword in question is `format`, shown here in TypeScript.

```typescript
const schema = {
  type: "object",
  properties: {
    author_email: { type: "string", format: "email" }
  }
};
```